To stop Claude Code's operational telemetry when traffic passes through an LLM gateway or proxy, give one environment variable the value `1`:

```bash
export DISABLE_TELEMETRY=1
```

The `DISABLE_TELEMETRY` variable matters for Claude Enterprise organizations with customer-managed encryption keys (CMEK). Their key covers Claude Code's command-line use, messages included, but it doesn't reach operational telemetry once a custom `ANTHROPIC_BASE_URL` sends Claude Code through a gateway or proxy.